**Q:** Scheduled task moved from Claude Desktop to the Claude Enterprise cloud. Does the move upload my files?

**A:** The move itself doesn't upload them. What leaves your computer is the task's settings, such as its name, prompt, model and schedule, along with the paths of any folders and files the task uses. The files themselves stay where they are, and a paused copy of the task remains on the computer. Later runs are a separate matter: the contents of any file that a run reads go to Anthropic. Claude Desktop makes this move only for Claude tab tasks that are on, for users who can run tasks in the cloud, and never under the HIPAA configuration.